**Refused values in a Claude Tag API `settings` object**

The Claude Tag API (beta, Claude Enterprise only) stores a request's `settings` object entirely or not at all when it comes to refused values. If it refuses any one value, it stores no setting from that request, including the valid ones. Channel setup isn't undone, however: a Slack channel that the request set up stays set up.